Scheduling recurring tasks, viewing several Claude Code sessions side by side, starting cloud sessions, and looking over diffs visually are all possible without opening a terminal or an IDE. A standalone app provides them, and Claude Code comes included with it. The coding features are reached through its **Code** tab once you have installed it, opened Claude, and signed in. This surface of Claude Code is the Claude desktop app.